An emoji reaction is enough to assign work in Jaime DeLanghe's channel at Slack: it puts an item on the list, and an agent takes the task. That example of making lightweight signals actionable sits beside two other tips, which are to let agents drive recaps, escalations, meeting prep and web roundups under human review, and to share all work in one channel for joint triage with humans setting priorities. All three appear in Anthropic's article "Turning conversation into knowledge: how Slack builds human-agent teams."